After renaming an encryption key through a script, a site reliability engineer wants to log proof that the change took effect, and he would rather not make a second call.

The reply already carries the record. The Claude API's beta Update External Key endpoint, `POST /v1/organizations/external_keys/{external_key_id}`, returns a `BetaExternalKey` object, the organization's CMEK external key config. An example 200 response looks like this:

```json
{
  "id": "ekey_01SDCCSbTxrXDpWc1phhtcfK",
  "attachment": {"type": "attached"},
  "created_at": "2024-10-30T23:58:27.427722Z",
  "display_name": "prod-us-key",
  "geo": "us",
  "provider_config": {
    "kms_arn": "arn:aws:kms:us-east-1:111122223333:key/abcd1234-5678-90ab-cdef-000011112222",
    "type": "aws",
    "region": "us-east-1",
    "role_arn": "arn:aws:iam::111122223333:role/anthropic-cmek"
  },
  "type": "external_key",
  "updated_at": "2024-10-30T23:58:27.427722Z",
  "user_profile_id": "uprof_01SDCCSbTxrXDpWc1phhtcfK"
}
```

His script can compare `display_name` with the value it sent, then log `id` and `updated_at`. The object's `type` is `"external_key"`, and it also shows `attachment`, `geo`, `provider_config`, `created_at` and `user_profile_id`.